**Handling the Agent Proxy key**

The Agent Proxy key, issued on claude.ai for Claude Code's self-hosted Agent Proxy (public beta), is kept in exactly one place: a file on the proxy's VM that only the proxy's account can read. Write it there from your own terminal, through a prompt that reads it without echo. Never place it on a command line or in chat. Don't send it with a cloud run-command service or `tee`, and don't type it into a `sudo` or SSH password prompt. Leave `set -x` and other tracing off in the shell or script that reads it.